Passing validation does not prove whose key it is. A developer at a legal-billing software company assumes that Anthropic will reject a key from the wrong account, so she plans to register whatever ARN arrives in a client's support ticket.

Under Enterprise Frontier Safeguards (EFS) on Claude Platform, Anthropic doesn't check who owns a customer's key, and whoever owns the key controls the encryption of that customer's data. The ownership check falls to the platform company, and it comes before the key is added.

She looks at the AWS account, Google Cloud project or Azure tenant in the returned values and confirms that it belongs to the client. The confirmation has to come from the company's own records or from a contact it already trusts. Only after that does she add the key in the Claude Console or through the Admin API.